The founder of a small software company uses one AI agent both to answer frustrated customers and to review pull requests. Some days it is blunt with customers and gentle with buggy code. Anthropic's article "Building multi-agent systems: When and how to use them," published January 23, 2026, describes this as a case for system prompt specialization: different tasks sometimes need personas, constraints or instructions that conflict when combined.

Anthropic's own examples match hers. Customer support calls for an empathetic, patient agent, while code review calls for a precise, critical one. Likewise, a compliance-checking agent needs rigid rule-following and a brainstorming agent needs creative flexibility. When a single agent has to switch between conflicting behavioral modes like these, the article says that separating it into specialized agents with tailored system prompts produces more consistent results. For the founder, that means one agent for support and another for review.